A travel-journal app has rebranded and wants its new name on the page where users approve a Claude account login. Its homepage, however, is on a domain that the company has never proven.

With Sign in with Claude (beta), a new name, logo, or homepage sends a live OAuth app back to review. To send a change for review, the homepage must be on a proven domain, one that your organization has shown it controls by adding a DNS TXT record. The only exception is a change that just removes the homepage or the logo.

A rename isn't a removal, so the travel-journal team needs the proof first. The record comes from the **Prove your domain** step in the Claude Console. A DNS change can take up to 48 hours to take effect, so the team should start well before the rebrand date.